Saved results in a 3D-printing slicer's review script are filed by position, as "task 1", "task 2" and so on. Reordering the list serves the wrong answer for the wrong question.

Anthropic's orchestration mode example (Claude API, Python SDK, `claude-opus-5-6`) files each subagent result by content instead. Its `journaled(prompt, compute)` helper hashes the prompt text with SHA-256 and uses the hex digest as the key in a local JSON journal:

```python
key = hashlib.sha256(prompt.encode()).hexdigest()
cached = _load_journal().get(key)
if cached is not None:
    print(f"[journal] cache hit for {key[:12]}", file=sys.stderr)
    return cached
result = compute()
```

`_load_journal()` reads that file. On a hit, the first 12 characters of the key go to stderr and the stored result comes back with `compute()` never called. Reuse requires exactly the same prompt text, so a reworded slicer question is a miss and runs again.